Having published a DNS entry to show that her publishing company owns its website name, Ingrid wants evidence that a check actually ran and how it was carried out.

That evidence is the `claude_directory_domain_checked` activity, a Claude directory activity type in the Compliance API. It records that a check was made of whether an organization controls a domain name it added, which is separate from the organization's email domains. Ingrid requests GET `/v1/compliance/activities` with `activity_types[]` set to `claude_directory_domain_checked`. Three fields describe each check. `domain` is the name that was checked, for example "example.com". `method` says how it was checked: `dns_txt` means looking for a DNS TXT record for the domain name, and the only other value is `unspecified`. `result` says what the check found, such as `proven` when the record that proves control was found.